# Questions about user identity in Claude Code's OpenTelemetry events

**An event records a Bash command. Whose action is it?**

If a developer started the Claude Code session, the action is attributed to that developer. The same holds for MCP tool calls and file edits. No separate service account stands in for the developer in that kind of session.

**Is that true of every session?**

No. Claude Tag channel sessions differ, because Claude works there as your organization's shared identity.

**Which attributes identify the user?**

Among the standard attributes on each event, four describe the authenticated user: `user.email`, `user.account_uuid`, `user.account_id`, and `organization.id`. They are present when the user is signed in with a Claude account. In a cloud session, they are present when the session's own credentials carry them. Events also include `user.id` and the per-session `session.id`.

**Can `user.id` stand in for a person?**

Usually it identifies an installation, since it is installation-scoped. In sessions signed in to a Claude apps gateway through `/login`, it holds the identity provider (IdP) subject taken from the token that the gateway issued.

**What about sessions that use a direct API key or a cloud provider?**

With a direct API key, Amazon Bedrock, Google Cloud's Agent Platform, or Microsoft Foundry, `user.id` identifies only the installation. To attach user identity, set `OTEL_RESOURCE_ATTRIBUTES` per user in the managed settings file:

```json
{
  "env": {
    "OTEL_RESOURCE_ATTRIBUTES": "enduser.id=jdoe@example.com,enduser.directory_id=S-1-5-21-..."
  }
}
```